Retrieve a Vault (`GET /v1/vaults/{vault_id}`, beta, Claude API) has an example 200 response with seven fields: `id`, `archived_at`, `created_at`, `display_name`, `metadata`, `type` and `updated_at`. Although a Claude Managed Agents vault stores credentials for agents to use in sessions, no credential values appear in this example body.

```json
{
  "id": "vlt_011CZkZDLs7fYzm1hXNPeRjv",
  "archived_at": null,
  "created_at": "2026-03-15T10:00:00Z",
  "display_name": "Example vault",
  "metadata": {
    "environment": "production"
  },
  "type": "vault",
  "updated_at": "2026-03-15T10:00:00Z"
}
```